Outtake's trust checkpoint for the Recon Agent, its autonomous cyber investigator built on Claude, sits at the exact point where the agent reaches out to the internet. As of Anthropic's July 22, 2026 article, Outtake was scoring the level of trust there and implementing a checkpoint that evaluates whatever the agent is about to touch. The questions it asks are: "Is this page an impersonation? Is it malware? Is it trying to prompt-inject the agent right now?"